**`text`: one input name, three meanings**

`text` appears on four members of the Claude API's browser use tool (`browser_toolset_20260801`), and the member decides how to interpret it. On `type`, it is a literal string entered wherever the focus currently is. On `key` and `hold_key`, it names keys, such as `"Enter"` or `"ctrl+a"`. On `javascript_exec`, which is disabled by default, it holds JavaScript code. An executor, the application code that runs each call, has to read `text` according to the member being called.